Before handing a skill or plugin to members, a Claude Enterprise organization under the HIPAA configuration needs to review it itself, one item at a time. The reason is that applying the configuration, which places local Claude Code and Cowork sessions under the Business Associate Agreement (BAA) with Anthropic, makes skill and plugin security scanning unavailable for as long as the configuration is applied.